**Q: I was told that pointing the Claude Office add-in at Azure AI Foundry always means putting an API key in the manifest. Is that so?**

Not always. The direct cloud setup in the `claude-for-msft-365-install` plugin has two Azure AI Foundry paths. The plain `foundry` path does use a key: you provision a Foundry resource plus an API key, and the manifest keys are `azure_resource_name` and `azure_api_key`. The keyless `foundry` path uses per-user Entra sign-in instead, with a Foundry resource and your organization's own Entra app. Its manifest keys are:

- `azure_resource_name`
- `entra_sso=1`
- `graph_client_id`
- `entra_scope=https://cognitiveservices.azure.com/.default`
- `gateway_auth_source=entra`